The maker of a meeting-notes app summarizes transcripts with Claude Sonnet 4.6 on Claude Models on Google Cloud (Anthropic managed). A business customer asks to choose who holds its safety data. The developer assumes such an option exists only for the Fable family and begins planning a model swap.

The swap is unnecessary. Enterprise Frontier Safeguards (EFS) for customer traffic lets eligible customers use supported models with safety data in a bucket held by the app's maker or the customer, and it covers Sonnet. On the Anthropic managed Google Cloud platform and on the Claude API, the supported Sonnet models are Claude Sonnet 5.6, Claude Sonnet 5.5, Claude Sonnet 5 and Claude Sonnet 4.6.

Summaries can keep using Claude Sonnet 4.6 through the Messages API, where EFS is in beta. The company needs Anthropic's approval before offering it.